**Recording the reasons, and not only the result**

Once a team has decided which Claude model tiers are cost-plausible enough to search, noting the list alone is incomplete. The basis goes on record with it. For the cost-plausibility screen, that decision rests on effort-matched cost projections for each tier's low-effort cell and on any evidence about tokens spent per task. In an eval-driven cost-reduction search, the home for both the verdict and its basis is the pre-registration.